A slider in a tabletop-RPG campaign generator lets game masters choose how long the adventure may be, and its value becomes `max_tokens`. At 21,000 the request works. At 22,000 it throws at once. The app makes non-streaming Messages calls through the Anthropic TypeScript SDK and sets no `timeout`.

The cause is the SDK's long-request check, which uses `max_tokens` to estimate how long a non-streaming Messages request could take. The highest value that passes is 21,333. Anything greater puts the estimate over 10 minutes, so the SDK throws an `AnthropicError` and sends nothing to the Claude API. A handler that checks only for `APIError` misses it, because `AnthropicError` is the parent class.

Capping the slider at 21,333 removes the error. For longer adventures, streaming the response is the recommended fix. Setting any `timeout` also turns the check off, but only as a last resort.